The evaluation dataset of the Claude Cookbook guide to retrieval augmented generation (RAG), published July 2, 2024, is described as relatively challenging. Some of its questions can only be answered correctly by synthesizing information from more than one chunk, meaning more than one piece of the split-up documentation. For that reason, the RAG system under test must be able to load several chunks at a time.